**We access Claude through a cloud platform. Can I still generate an environment key in the Claude Console and give it to our sandbox worker?**

That key won't work there. An environment key authenticates a worker, the process that runs tool calls on your infrastructure, to its queue when you use the Claude API. If you use Claude Managed Agents (beta) through Claude Platform on AWS or Claude Models on Google Cloud (Anthropic managed), a self-hosted sandbox worker authenticates with that platform's credentials, and keys generated in the Claude Console aren't accepted.

The change also covers your own machine. Calls you make from there, such as creating sessions or reading queue stats, use the cloud platform's credentials in place of a Claude API key.